Before tidying up Claude's configuration across a logistics firm's Slack, Marek wants a list of only the values each channel has set for itself, ignoring anything passed down from above.

`BetaClaudeTagSettingSources`, in the beta Claude Tag API, gives for each setting the settings level that its value in `settings` comes from. Marek should read it without `include_inherited`. In that case a setting that the channel or workspace stores has a source naming that channel or workspace itself. A setting that it does not store has null, with one exception: `instructions` has an empty list. Two members of the sources object for a channel that stores neither setting look like this:

```json
{"model": null, "instructions": []}
```

Marek's check therefore treats both null and an empty `instructions` list as "not stored here".